"Who do I set up as the payee for this?" asks the purchasing clerk at a bike-share operator. The engineering team runs fleet-maintenance agents on self-hosted Claude Managed Agents and wants their sessions reviewed automatically. Nobody on the team is sure where the charges for those reviews will come from.

The feature they are adopting is risk detection, and the payee is the server's inference provider, the service through which the server makes its model calls. Each review calls Claude Haiku 5.5 by way of that provider, and the provider bills the company for the calls. The clerk should therefore expect review charges from the inference provider that the server uses. If the team wants a figure to look at in the meantime, administrators can see what the last completed check cost on the **Risk detection** page.